**Q: I saw `inferenceGatewayAutoModeServerChecks` among our Claude Desktop gateway settings. What does it do, and is it already on for us?**

**A:** It is off unless someone turns it on. Claude Desktop v4.16336.0 (2026-11-03) added `inferenceGatewayAutoModeServerChecks` for third-party (3P) deployments. When it is on, the provider behind your gateway checks risky Auto mode actions. For that check, the provider is sent session details such as folder paths and a user name, so know that this information goes to the provider before you enable it. The release notes also described it as a temporary setting.